An engineering manager is preparing a quarterly review and needs a count of the agents her group created in that quarter only. She also wants to know whether an agent created exactly at the opening or closing moment is counted.

The `anthropic_beta_agents` data source in the Anthropic Terraform provider lists Claude Managed Agents agents and can filter them by creation time. Two optional String arguments set the window. `created_at_gte` returns agents created at or after the given time, and `created_at_lte` returns agents created at or before it. Both bounds are inclusive, so an agent created exactly on either edge appears in the results.

```hcl
variable "quarter_start" { type = string }
variable "quarter_end" { type = string }

data "anthropic_beta_agents" "quarter" {
  created_at_gte = var.quarter_start
  created_at_lte = var.quarter_end
}

output "agents_created" {
  value = length(data.anthropic_beta_agents.quarter.items)
}
```